**My MDM template writes `"true"` in quotes for `disableRemotePreviewScripts`. That counts as on, doesn't it?**

No. The Claude desktop app acts only on the JSON Boolean `true` for this key. Every other value is ignored, so scripts in SSH and WSL HTML previews would keep running. Values that aren't Booleans at all, the string `"true"` and the number `1` being examples, are ignored and additionally log a warning.

Drop the quotes so that `managed-settings.json` contains:

```json
{
  "disableRemotePreviewScripts": true
}
```

That snippet is the key on its own, as added to managed settings a computer already receives. If the computer gets no other Claude Code managed settings, also set `parentSettingsBehavior` to `"merge"`.